**My MCP server returns `-32602` "Invalid params" when a tool argument fails validation, which I always thought was the proper way. Yet the model keeps repeating its mistake. Why?**

That response is a Protocol Error, a plain JSON-RPC error, and Model Context Protocol proposal SEP-1303 (created 2025-08-05, status Final) describes exactly this pitfall. The MCP client catches Protocol Errors at the application level, so the explanation never enters the model's context window and the model retries blindly. In the proposal's flight-booking example, a past `departureDate` is rejected, the model submits another past date, and the loop continues until the task fails. The proposed remedy is a Tool Execution Error: a tool result with `isError: true`. SEP-1303 records the design as accepted; check the current MCP specification for today's requirements.